Code that works with Claude Managed Agents (beta) from Ruby, TypeScript or Python reaches agents and sessions by an identical dotted path in each Anthropic SDK. Starting from the client object, it goes through `beta` and then names the resource in lowercase. Sessions and agents are therefore found at these two namespaces:

```
client.beta.sessions
client.beta.agents
```